"We've heard all of this before," the finance director tells the security manager at a manufacturing company, pointing at a proposal for several multi-quarter projects. "Why fund it now?"

Michael Moore's December 2026 Anthropic article "Seven security projects for defenders to start now" concedes the first point: none of its seven projects are new ideas. What has changed, Moore writes, is how much time defenders have when something goes wrong.

The article is also candid about cost. The projects take time and budget, and many need buy-in from teams beyond security, which is why the finance director is in the room. The counterweight is that, in Anthropic's experience, AI can now take on much of the work that used to stall projects like these. The manager can argue from both facts: defenders' time to respond has changed, and much of the labor that blocked these projects may now be handled by AI.